**`claude plugin eval` for subagent delegation**

`claude plugin eval` is a Claude Code command that can measure how reliably Claude delegates to a subagent, provided that the subagent ships in a plugin. It takes realistic prompts, runs each one with the plugin and without it, and scores the results. This replaces checking prompts one at a time to see whether Claude hands the work to the subagent.

```bash
claude plugin eval
```